Reviewing a draft from Anthropic's AI Governance plugin (anthropics/claude-for-legal), a product counsel sees a caution attached to a statutory date and asks why it is there. It comes from the AI Governance Currency Watch, a reference file listing the areas of AI law most likely to have changed. The file tells the plugin's skills that whenever they cite an effective date, threshold or obligation in AI law, they should add this note:

"AI law is moving fast — this date/rule may have changed since my training. Verify at [source]. See `references/currency-watch.md` for the live list."

The note does three things: it warns that the rule may have changed since training, names where to verify it, and points to the live list. The counsel should check the named source before relying on the date.